The pipeline was green, yet Claude never used the ticket-tracker tools that Rosa expected. Her script checked only the exit code of `claude -p`, Claude Code's non-interactive mode. The cause was a `url` entry in her MCP server configuration that had no `type`.

Claude Code validates each `--mcp-config` entry at startup and skips any entry that fails validation, such as Rosa's. The run then continues and exits cleanly, so the exit code says nothing about the missing server.

To catch a server that never loaded, Rosa's script should use `--output-format stream-json` and inspect the `system/init` event, which reports session metadata. Two fields matter there: `mcp_servers` lists the servers in the session, and `mcp_server_errors` lists the entries that config validation skipped. She can fail the job when `mcp_server_errors` holds anything.